For dbt work, the Data Engineering plugin in the Claude plugin marketplace relies on Astronomer Cosmos to integrate dbt projects into Apache Airflow. Its listing says the integration supports multiple execution modes and multiple parsing strategies. dbt integration is also one of the areas covered by the plugin's more than 30 skills.